Eight characters is the threshold: if a draft reply contains a run of eight or more characters taken from a pasted credential, Claude has to rewrite it before sending. The check backs a ban on echoing the value in any form, which covers quotation, code formatting and even the advice to rotate it. Wording such as "the secret you pasted" or "the token you pasted" stands in for the value. This is an approval gate of the `onboarding` skill in the Claude for Manufacturing plugin.